A greeting-card verse generator should show a "back soon" banner when its Claude spending is cut off. Its Rust developer found the right constant, compared it directly with the value from the error, and got a type mismatch.

In the Claude API Rust SDK (beta), an API error's `error_code()` is compared against an optional reference. The constant therefore needs both a `Some(...)` wrapper and an `&`. The check for an enforced spend limit, used here as a guard on the `CallError::Api` variant that holds API errors, reads:

```rust
use anthropic::CallError;

match client.messages().create(params).await {
    Ok(message) => println!("{}", message.text()),
    Err(CallError::Api(error))
        if error.error_code()
            == Some(&anthropic::error::ErrorCode::EnforcedSpendLimitReached) =>
    {
        eprintln!("Spend limit reached: {error}");
    }
    Err(error) => return Err(error.into()),
}
```

The error code is the tool for one specific failure like this. A broader category, such as a rate limit, is tested with `kind()`.